**`cat >> docker-compose.yaml` for the sample MCP server**

`cat >> docker-compose.yaml` appends the Python sample MCP server, as the service `hello-mcp`, to a Docker Compose deployment of MCP tunnels on Claude Platform (research preview). The command is the same with or without programmatic access.

```bash
cat >> docker-compose.yaml <<'EOF'

  hello-mcp:
    image: python:3.13-slim
    working_dir: /app
    volumes:
      - ./hello_server.py:/app/hello_server.py:ro
    command: sh -c "pip install --quiet mcp && python hello_server.py"
    restart: unless-stopped
EOF
```

The proxy route `echo: http://hello-mcp:9000` targets this service. You can replace that route with your own or add yours next to it.